**Finding a sensitive plugin option in Claude Code**

A sensitive value entered in a Claude Code plugin's `userConfig` dialog ends up in one of two locations. The macOS Keychain is used first on a Mac. The file `~/.claude/.credentials.json` receives the value in two cases: when the Keychain refuses the write, and when the platform lacks a supported keychain. This explains why such a value is missing from the settings key that holds the plugin's non-sensitive answers, `pluginConfigs`.